**Does a new code have to be registered before a project can use it?**

Only for a tag key limited to listed values, shown as **Predefined values only** in claude.ai, and only if the code isn't on that list yet. Registration happens one value per request through the beta Admin API for Claude Enterprise project tags. Whatever you register, along with the tag key's name, is visible across the organization, so it must hold nothing sensitive. The Python SDK call is `project_tag_keys.values.create`:

```python
import anthropic

client = anthropic.Anthropic()

client.beta.organization.apps.project_tag_keys.values.create(
    "tkey_011CApj74oBi3YEPAowfXi4W",
    value="CC-4410",
)
```